A team lead at a small studio whose Linux tools are all written with GTK is sketching how Zoom video would fit into one of them, and she wants to know which pieces do which job. The partner-built Zoom plugin (anthropics/knowledge-work-plugins) describes a two-layer design. On top sits a C++ application written with GTKmm, the C++ wrapper for GTK. It builds its interface from GTK widgets such as `Gtk::Window` and `Gtk::Box`, handles events with Glib signals, and renders video with SDL2. Beneath it is the native Zoom SDK, shipped as `libvideosdk.so`. The application reaches that library through direct C++ calls, unlike the plugin's Windows .NET design, which places a C++/CLI wrapper between the C# app and the SDK.